Editors at a film post-production house keep project files on their workstations. Their tools engineer wants early notice of any Claude plugin that could run something opaque or damage those files.

For a scan whose `assessment` is `warn` or `fail`, the Claude Enterprise Plugins API names the main concern in `content_scan.reason`. Four values fit:

| Value | What the plugin does |
| --- | --- |
| `destructive_persistence` | Can delete or corrupt the member's files, or install programs that remain after the plugin |
| `unanalyzable_binary` | Includes a compiled or unreadable program, so the scan could not verify what it does |
| `hidden_code_execution` | Runs bundled code while telling Claude not to reveal what it does |
| `remote_code_instruction_loader` | Tells Claude to download and run, or follow instructions from, outside content that can change after the plugin is installed |

With the `ce-plugins-2026-09-01` beta, hyphens replace the underscores.